A meal-kit company's nutrition coach, built on the Claude API, keeps subscribers waiting, and its developer has collected a dozen tricks for shortening that wait. The finance lead wants to know which ones raise the bill. In Claude API latency work, a lever is any change that might cut the wait, and eight levers carry a price: fast mode, pre-warming, a longer cache duration, keep-alives, hedged requests, concurrent subagents, a larger model and a higher effort level. For each of these on her list, the developer sets today's cost per task beside what the lever would add, taking that figure from the lever's current documentation page. Tricks outside the eight are not thereby safe for quality. Any change counts as a win only once the project's eval shows quality held and a measurement shows the wait fell.